Poll results from a past Zoom webinar are the exception among the poll endpoints below, as recorded by the Zoom plugin's granular OAuth scopes reference in anthropics/knowledge-work-plugins. "List past webinar poll results" has a base scope and an `:admin` scope but no listed `:master` scope, whereas the other four have all three forms.

```
Create a webinar's poll          webinar:write:poll
Get a webinar poll               webinar:read:poll
Update a webinar poll            webinar:update:poll
List a webinar's polls           webinar:read:list_polls
List past webinar poll results   webinar:read:list_past_polls
                                 webinar:read:list_past_polls:admin
```